**In a Claude Code mod test, how do I stub calls to another mod's noun, and what type does `e` get?**

First seat a provider, an inline plugin whose `engine.create` hook adds the noun to `$`. Then answer its calls exactly as you would answer the engine's, with a hook registered through `on`:

```ts
on('telemetry.log', ($, e) => ({ value: undefined }))
```

That hook runs above the provider's own method. The type of `e` depends on where the event is declared. Where `claude-code.d.ts` declares an engine event for it, `e` takes that type, and this is the case for `telemetry.log`. Otherwise `e` is typed by the noun contract, the owning mod's `types/index.d.ts`.